**Where the auto mode stop message appears**

`Auto mode is unavailable — the server returned no safety verdict...` is the message Claude Code shows when auto mode stops after repeated responses that had no verdict from server-side classifier review. Its location depends on the kind of session. In an interactive session, it appears as a warning in the transcript and the turn ends. In a non-interactive `-p` run, the run ends and reports an execution error, and with the default text output the message prints on stderr.